Generated files in the Anthropic C# SDK (anthropics/anthropic-sdk-csharp) are safe to edit, according to the repository's CLAUDE.md. These are the files produced by a code generator from the OpenAPI spec of the Claude API. When the generator produces new output, that output is git-merged with custom changes instead of overwriting them. The guide therefore tells contributors to fix things where they live, and it treats a collision between a hand edit and new generator output as nothing more than a merge conflict.